Over a year, an engineering manager's monorepo has collected fifteen model-based checks that all fire on the same Claude Code event. He sees some of them start later than others and worries that the late ones use up their time limit while waiting.

When a Claude Code hook event fires, its matching hooks run in parallel. A limit applies to prompt hooks (`type: "prompt"`) and agent hooks (`type: "agent"`, which are experimental): if more than 12 of the matching hooks are of these types, 12 of those run at once and the rest start as running ones finish. With fifteen, three wait their turn.

The waiting costs them nothing from their allowance. A handler's `timeout`, the number of seconds before it is canceled, starts counting only when that hook starts. He has no need to pad the `timeout` values to cover time spent in the queue.